The /, @, and : keys are the insert keys in Claude Docs. Typing / inserts a block, such as a table, code block, checklist, or date. Typing @ mentions a person, a date, a doc tab, or another doc, where a doc tab means one of the tabs within a doc. Typing : inserts an emoji by name.